**When the parent model runs in place of a requested subagent model**

A workflow agent, a forked skill, a slash command or a resumed background agent in Claude Code can ask for a particular subagent model. If that model is restricted, the parent model may run in its place. To make that substitution visible, version 2.1.223 of Claude Code (August 6, 2026) introduced a warning about the restricted model.